Deleting the right Kubernetes Secret later depends on a note made at the very start of a connect token swap. For a Claude Enterprise MCP tunnel on Helm with a self-stored token, the old Secret still contains the leaked credential. It must never come back into use, whether by re-entering its name in your values or by rolling back to an earlier revision that refers to it. The name to record first is the one in `tunnel.connectTokenSecret`.